**Q: I've been digging through the Claude Code docs for instructions on installing Claude Tag in Slack, and all I find is a short overview. Where are the real instructions?**

Look on claude.com. The Claude Tag documentation there covers both setup and usage, so it's what to read to get the integration running and begin using it. The product page for Claude Tag is at https://claude.com/product/tag. For context, Claude Tag is the Slack integration that runs `@Claude` in your team's channels, where anyone in a channel can tag it into a thread and assign a task. It's available on Team and Enterprise plans.